**New to auditing here. Can I tell from the compliance feed when one of our owners spins up another Claude Console organization, and who's running it?**

Yes. The Claude API's compliance activity feed, `GET /v1/compliance/activities`, records this as `platform_organization_created`. It means an owner of the organization created a Claude Console organization under the same parent organization. Two fields give you the context: `admin_email` is the email address of the new organization's initial administrator, and `parent_organization_id` identifies the parent that both organizations belong to, in a form like "parent_org_01HX...". The `actor` field shows who performed the action. To fetch only these events, filter by type:

```
GET /v1/compliance/activities?activity_types[]=platform_organization_created
```